**`comments_status` in a security posture response**

`comments_status` is a field returned by the Claude Compliance API endpoint `GET /v1/compliance/organizations/{organization_id}/security_posture`. It reports whether the comments saved with control attestations were read. With `available`, they were read, so a null `comment` means that none exists or that the attestation was saved moments ago. With `not_enabled`, the endpoint does not return comments for the organization, and every `comment` is null. The remaining values are `not_permitted`, `requires_organization_key` and `unavailable`. More values can be added, and an unknown one should be read as `unavailable`.